**What can I put under `filesystem` in the sandbox settings of the TypeScript Agent SDK? I only see network examples.**

The `filesystem` property of `SandboxSettings` takes a `SandboxFilesystemConfig`, which holds the read and write restrictions for sandbox mode. It has four properties. All are optional arrays of file path patterns, and each defaults to `[]`:

```typescript
type SandboxFilesystemConfig = {
  allowWrite?: string[];
  denyWrite?: string[];
  denyRead?: string[];
  allowRead?: string[];
};
```

`allowWrite` grants write access, `denyWrite` refuses it, `denyRead` refuses read access, and `allowRead` re-opens paths for reading inside a `denyRead` path. You pass the object through `options.sandbox.filesystem` in `query()`. Sandbox mode itself is off by default, so set `enabled: true` in the same `sandbox` object.